Claude Code asks for adaptive reasoning when the model is Claude Opus 4.6, Claude Sonnet 4.6, Claude Haiku 5.5, Claude Fable 5 or a later one. If an LLM gateway sends such a request to an upstream model build that doesn't accept it, the result is a `400` mentioning `thinking` or `adaptive`, for instance `Input tag 'adaptive' found`. Upgrading the upstream behind the gateway resolves it. Users of Opus 4.6 or Sonnet 4.6 have an alternative to the upgrade, which is setting `CLAUDE_CODE_DISABLE_ADAPTIVE_THINKING=1`.